Tobias is wiring a homework-help chat bot to the Claude Agent SDK and has a container that stays up around the clock. He can't work out how messages from many students should reach the right conversation inside it.

In the Agent SDK's long-running session pattern, where persistent containers serve ongoing work, the container exposes an HTTP or WebSocket endpoint for incoming traffic. Behind that endpoint, each active session is mapped to a long-lived query and to the `claude` CLI subprocess that the SDK spawns for that query and talks to over stdio.

So Tobias's application accepts each student's message on its HTTP or WebSocket port, finds the session it belongs to, and hands it to that session's query. The subprocess itself does not listen on the network. With thirty students in active sessions, the container would be running thirty such subprocesses.